**What cases belong in my dispatcher once there's no token left?**

*Building the state machine around Claude's Resumable Messages beta. Is `stop_details` sometimes missing? What do I switch on?*

With the feature enabled, every response includes `stop_details`. If it holds no `available` token, branch on `stop_reason`:

| `stop_reason` | Action |
| --- | --- |
| A value such as `end_turn` | The turn ends; handle the last response. |
| `tool_use` | Add `content` to the turn's `assistant` message, then handle client tools; earlier responses can have tool calls too. |
| `refusal` | Don't run the response's tool calls. |
| `schema_enforcement_failed` | Rare. Discard the response and don't run its tool calls. |
| `model_context_window_exceeded` | Handle as a response with no token. |
| `max_tokens`, `server_timeout`, `pause_turn` | `stop_details.resumption` has another type, such as `unavailable`. |